An in-editor coding chat on Claude Sonnet 5.5 has a slider labeled "try harder". The plan is for quick, unreasoned replies throughout, with users free to move the slider at any message and push it to the top.

Two limits on turning off thinking affect this design. Thinking is the reasoning Claude does before it answers, and effort is the setting lowered for faster or cheaper responses. Several models permit thinking off only at `high` effort or lower: Claude Sonnet 5.5 (with `thinking.type` set to `"between_tools"`), plus Claude Haiku 5.5 and Claude Opus 5 (with `"disabled"`). On such models, effort also can't change partway through a conversation.

So the Messages API integration should cap the slider at `high` and lock it once a chat begins. A different level can be chosen at the start of a new conversation. Effort still shapes the text and tool calls while thinking is off.